The `ant` CLI and the Anthropic SDK take over two chores when they call the beta Usage and Cost Analytics API on Claude Platform. First, they add the `anthropic-beta` and `anthropic-version` headers that each request requires. Second, they retrieve the remaining pages while the caller reads through the results. Automatic paging affects what `limit` means: a value such as `limit=10` sets the size of each page and puts no ceiling on the number of rows that iteration yields.